**`error_log()` and `Kernel#warn`: where the two-variable warning goes**

`error_log()` in PHP and `Kernel#warn` (standard error) in Ruby carry one shared warning in the Anthropic SDK releases for Claude API version `2026-10-21`:

```text
Anthropic: ANTHROPIC_API_KEY and ANTHROPIC_AUTH_TOKEN are both set. Using ANTHROPIC_API_KEY.
```

It appears when no credential is passed and both variables are set. The client sends the key, leaving PHP's `authToken` property empty and Ruby's `client.auth_token` as `nil`. Each process warns once, which for PHP on a web server is once per request. Unset the unused variable to end it.